Preserved thinking on Claude Platform includes prefix checks. These checks apply to certain edits made to earlier turns of a conversation, and they run on certain Claude models. A failed check does not have the same effect everywhere: what happens depends on the model. There are two outcomes, and an application needs to know how to handle both.